A quality engineer at a stamping plant has press sensor readings in one file and repair logs in another. A pressure dip seems to line up with a repair, but the two systems' clocks disagree, and she wonders whether the match means anything.

The `root-cause-capa` skill in Anthropic's Claude for Manufacturing plugin calls timestamps misaligned across systems its highest-risk failure mode. It tells Claude to verify time alignment first, detect any misalignment and refuse to correlate sources whose clocks it could not align. The skill's reasoning is that "a spurious correlation stated confidently is worse than no answer."

The refusal does not end her investigation. Without a verified clock alignment, analysis that does not depend on time still runs, and the output says which analysis is which, so she can see which conclusions survive.